An analyst at an investment firm, Daniel, compares a stack of financial reports each quarter. One giant prompt feels unwieldy, so he wants to split the reading among several model calls and then merge the findings.

That design is the orchestrator-workers pattern. A central LLM (large language model) dynamically delegates tasks to worker LLMs and then synthesizes their combined results. Anthropic described it in the Claude Cookbook recipe "Orchestrator workers", published in December 2024 under Agent Patterns.

An earlier recipe matches Daniel's material closely. "Using Haiku as a sub-agent", by Alex Albert (March 2024), analyzed financial reports with two Claude models in different roles: Haiku sub-agents handled extraction, and Opus handled synthesis. Daniel can read the December recipe for the general delegation pattern, then follow the March one, with sub-agents extracting from the reports and one model combining what they return.